Dreaming is an optional addition to an always-on agent's memory, described in Anthropic's guide "Building always-on agents." It reviews past sessions, which are the transcripts of messages and tool calls, in order to curate memories. The guide says dreaming can replace outdated entries and find patterns that only show up across many runs. It comes on top of the memory that the agent saves during a run, meaning during one of its brief periods of work.